Team names starting with "IDP-" were supposed to mark the ones synced from the company login system at a solar installer, but half the administrators forgot the prefix. The developer of an internal admin panel can no longer tell hand-made teams from synced ones in the firm's Claude Enterprise (claude.ai) organization.

The naming rule can go, because the Admin API labels every group with its origin. Groups, which connect members to custom roles, each carry a `source_type` field with one of two values. `direct` marks a group created in claude.ai. `scim` marks a group provisioned by the organization's identity provider.

The panel calls `GET /v1/organizations/rbac_groups` with an Enterprise Admin API key that has the `read:rbac_groups` scope and sorts the results on `source_type`. A single group shows the same field at `GET /v1/organizations/rbac_groups/{rbac_group_id}`.